**The options property comment in tools/browser.py (browser-use-demo)**

The `options` property in `browser_use_demo/tools/browser.py`, from the browser-use-demo quickstart in anthropics/claude-quickstarts, received a clarifying comment on 1/18/26. The comment explains that this implementation uses fixed 1920x1080 dimensions with empirical coordinate correction. It also directs users to the "Handle coordinate scaling" part of the computer use documentation, which covers the recommended approach of downscaling on the client side.